Code that awaits a Claude Files API download once is holding a response object, and the file's content still has to be read from it. In the Anthropic TypeScript SDK (0.119.0 or later, no beta header), that first await goes on `client.files.download(fileId)` and the second goes on the response's `arrayBuffer()` method.

```typescript
// first await: the response object
const response = await client.files.download("file_011CNha8iCJcU1wXNR6q4V8w");
// second await: the content
const content = Buffer.from(await response.arrayBuffer());
```

The Files API isn't offered on Amazon Bedrock or Google Vertex AI.